# Code review: a project subagent file for Claude Code

A pull request adds this file to the project's `.claude/agents/` directory. It defines a subagent, a specialized assistant to which Claude delegates tasks.

```markdown
---
name: Explore
description: Finds migration files. List every file, group by year, note the author, flag missing rollbacks, quote table names, sort by date, and end with a three-line summary.
tools: Read, Grep, Glob
model: haiku
---

You search for migrations.
```

**The idea is sound.** The team keeps spawning the same worker with the same instructions, which is the case for a custom subagent. It can have its own prompt, tool restrictions, permission mode, hooks, and skills.

**The name has consequences.** A project or user subagent called `Explore` replaces Claude Code's built-in Explore and keeps its own `model` field. With `model: haiku`, that is how to run exploration on a lower-cost model, but this worker is specific to migrations. Also, Claude Code v2.1.349 and later ignore a project subagent with a built-in name on a self-hosted runner using `--trust-workspace false`. Please rename it.

**The detail is in the wrong place.** Claude decides when to delegate from the description, so it should be clear, and brief because descriptions occupy context. Claude Code warns once non-built-in descriptions exceed 15,000 tokens combined. The system prompt loads only when the subagent runs, so the instructions belong there.

```markdown
---
name: migration-finder
description: Finds and summarizes database migration files.
tools: Read, Grep, Glob
model: haiku
---

List every migration file, grouped by year and sorted by date. Note the
author, flag missing rollbacks, quote table names, and end with a
three-line summary.
```